Full Protocol Mode of the clinical-trial-protocol-skill, from Anthropic's life-sciences repository, runs Steps 0-5. It begins with Step 0 (Initialize Intervention) and Step 1 (Research Similar Protocols). Step 2, Protocol Foundation, generates protocol sections 1-6, covering foundation, design and population. Step 3, Protocol Intervention, generates sections 7-8 on intervention details. Step 4, Protocol Operations, generates sections 9-12 on assessments, statistics and operations. Step 5, Generate Protocol, creates a professional file ready for stakeholder review.